At a community food bank, operations coordinator Samuel is introducing Claude to caseworkers and volunteer organizers who have little time for training. He had planned to write his own handout, and he also needs something for himself as the person administering Claude.

Claude Academy already has two short nonprofit tutorials, divided by audience. "Claude for nonprofits partnership guide for all users" lasts 2 minutes and is the one for everyone on his team. "Claude for nonprofits partnership success guide for admins" lasts 4 minutes and is aimed at administrators such as Samuel. He can go through the admin tutorial himself and point his colleagues to the all-users tutorial. Both appear under "Learn more" on Claude Academy's page for Claude.